**Self-hosted sandbox, defined**

"Self-hosted sandbox" names a Claude Managed Agents (beta) environment whose config type is `self_hosted`. It shifts tool execution, files and network egress away from Anthropic-managed cloud sandboxes, which are the default, and onto infrastructure under your control. The agent itself keeps running at Anthropic. Tool inputs and outputs continue to pass to Managed Agents on Anthropic's side, because the model needs each result to decide its next step. In Python:

```python
client = anthropic.Anthropic()

environment = client.beta.environments.create(
    name="self-hosted", config={"type": "self_hosted"}
)
```